**How do I search for text in a Claude Code fullscreen conversation?**

Use the search built into transcript mode, the review view of Claude Code's fullscreen rendering (a research preview). Press `Ctrl+o` to open transcript mode, press `/`, and start typing to find matches. `Enter` accepts the search. `Esc` cancels it and puts your scroll position back where it was before you began.

To step through the results, press `n` for the next match and `N` for the previous one. Those two keys work after the search bar has been closed. For example, to revisit each mention of a failing test, type `/` and the test's name, hit `Enter`, then tap `n` until you reach the one you want.